**Click emulation in tools/browser.py (browser-use-demo)**

`browser_use_demo/tools/browser.py`, part of the browser-use-demo quickstart in the anthropics/claude-quickstarts repository, contains click emulation methods with a link to Microsoft Playwright. The first changelog entry for the file, dated 9/23/25, names Playwright's click emulation implementation as their origin. It explains that the methods were developed with reference to Playwright's source code during debugging, with the aim of ensuring reliable mouse interactions.